**Decision guide: what a manual Go tool loop does for each stop reason**

Every Claude Messages API response reports why it ended. In the Anthropic Go SDK that value is `resp.StopReason`, and a hand-written tool loop picks its next move from it. Check the cases in the order below, after the response has been added to the history.

**Is it `anthropic.StopReasonPauseTurn`?** A server-side tool has hit its iteration limit. Send the history again, with the paused assistant response at the end and no new user message, so the turn can continue. Put a bound on this: the sample loop below counts consecutive pauses, fails if the turn is still paused after 5 resumes, and sets the count back to 0 on any other stop reason.

**Is it anything other than `anthropic.StopReasonToolUse`?** Leave the loop without running tools. Any stop other than `tool_use` can cut a tool call off.

**Is it `anthropic.StopReasonToolUse`?** Run the requested tools and gather their results. If the collection turns out to be empty, exit. On rare occasions a response stops with `tool_use` yet holds no tool call, and an empty user message should not be sent.

```go
// pauses := 0 is declared before the for loop
messages = append(messages, resp.ToParam())

if resp.StopReason == anthropic.StopReasonPauseTurn {
    pauses++
    if pauses > 5 {
        log.Fatal("turn still paused after 5 resumes")
    }
    continue
}
pauses = 0

if resp.StopReason != anthropic.StopReasonToolUse {
    break
}

toolResults := []anthropic.ContentBlockParamUnion{}
// run each tool call and append its result to toolResults

if len(toolResults) == 0 {
    break
}
messages = append(messages, anthropic.NewUserMessage(toolResults...))
```

Order matters for the first two checks. The pause test has to come first, since `pause_turn` is also "not `tool_use`" and would otherwise end the loop.